Lena writes copy for a fitness app, and her draft landing page calls the product the fastest way to get in shape. She sends it to the company's counsel, who has to decide which statements can stand as written.

Counsel has the Product Legal plugin from the Claude marketplace, which includes a skill named marketing-claims-review. It reviews marketing copy for claims that need one of three things: substantiation, meaning support for what the claim says; reframing; or cutting.

The skill is meant for moments when the user says "review this marketing copy", "check these claims" or "can we say this". Counsel could supply Lena's draft and write "check these claims". Checking marketing copy for claims that need substantiation is one of the four jobs named in the Product Legal listing, beside launch reviews, quick answers and flags on upcoming launches.